A data scientist submits a pull request that changes a Jupyter notebook. She is drafting review rules for her team and wonders how a reviewer should point to a spot in a notebook: by counting cells, or some other way.

The `review-pr-ci` command in the anthropics/claude-cookbooks repository, which reviews pull requests and posts the result to GitHub, has a guideline for this. For Jupyter notebooks it tells Claude to reference code snippets instead of cell numbers, and gives the example "in cell with `data = pd.read_csv(...)`". The location is identified by code that appears in the cell.

The command's review template applies the same idea in its checkbox list of actionable feedback:

```markdown
- [ ] `notebook.ipynb` (in cell with `some_code = ...`) - Description
```

In that template an ordinary Python file is cited by line, as in `file.py:42`, while the notebook entry quotes code.